Matching a web search outcome to the call that produced it takes one comparison on the Claude API: the `tool_use_id` of the `web_search_tool_result` block equals the `id` of the call. The two belong to the same assistant turn, though the result is absent from the response when Claude simultaneously called one of the developer's client tools. Calls that Anthropic runs are `server_tool_use` blocks, recognizable by an `id` beginning with `srvtoolu_`.